Pointing a browser action at a specific page element in Anthropic's beta Messages API starts with an earlier `find` or `read_page` result, which supplies element references. Such a reference belongs to the tab it came from, and it goes stale once that tab navigates or the page undergoes a major re-render. The object that carries the reference into a later action is called `BetaBrowserRefTarget`, shown here as the `target` of an action's input.

```json
{"target": {"type": "ref", "ref": "ref_7"}}
```